Next month a translation agency will launch a subtitle-polishing tool on one of Claude's latest models. Its developer has written prompts for years and knows the general craft well. The open question is narrower: what should be tuned for the particular model that the tool calls?

Anthropic keeps model-specific tuning guidance for Claude's latest models in "Prompting best practices", found at https://platform.claude.com/docs/en/build-with-claude/prompt-engineering/claude-prompting-best-practices. That is the place to begin, and it is also the living reference for Claude prompting techniques such as examples, XML structuring and prompt chaining. The developer should read the guidance that applies to the chosen model, adjust the subtitle prompt, and test against the tool's success criteria. Anthropic's GitHub prompting tutorial is a weaker fit for this question, because it was written for Claude 3 models and "Prompting best practices" takes precedence wherever the two differ.